**Decision guide: which approval route fits your Claude Code channel?**

Claude Code checks channels against an approved allowlist. A channel is an MCP server that delivers external events to a Claude Code session, and the feature is in research preview. On Team and Enterprise, the organization also has to enable channels explicitly. The right route depends on where the channel comes from.

**You want a channel plugin from `claude-plugins-official`.** The channel plugins there make up the default allowlist, so they are approved as long as that default is in effect.

**You built a channel and want others to be able to install it.** Package it as a plugin and publish the plugin to a marketplace. This solves distribution only. Hosting it in your own marketplace leaves it off the approved list, which means it runs only with `--dangerously-load-development-channels`.

**Your organization wants a custom channel approved.** An admin adds the plugin to the organization's own `allowedChannelPlugins` list. This list is a replacement for Anthropic's default allowlist and is not merged with it. Once the organization has its own list, that list defines what is approved, so the admin should include every channel plugin that people need, official ones too.

| Situation | What applies |
|---|---|
| Channel plugin in `claude-plugins-official`, default allowlist in effect | Already approved |
| Channel in your own marketplace, not on any allowlist | Needs `--dangerously-load-development-channels` |
| Custom plugin that the organization wants approved | Admin includes it in `allowedChannelPlugins` |
| Organization has set `allowedChannelPlugins` | The default Anthropic allowlist is replaced |